**Q: I'm scripting against Zoom Marketplace app manifests. Which OAuth scopes do export, validate and update need?**

A: Two of the three are reads and one is a write. The Zoom plugin for Claude, a partner-built plugin in the anthropics/knowledge-work-plugins repository, maps Zoom API endpoints to granular OAuth scopes in `skills/oauth/references/granular-scopes.md`. Its Marketplace Manifest table gives these pairings:

| Endpoint | Scopes |
|---|---|
| Export an app manifest from an existing app | `marketplace:read:app`, `marketplace:read:app:admin` |
| Validate an app manifest | `marketplace:read:app`, `marketplace:read:app:admin` |
| Update an app by manifest | `marketplace:write:app`, `marketplace:write:app:admin` |

Validation therefore sits under the same read scopes as export, and only the update uses `marketplace:write:app` or its admin form.